# Prompt-based hooks in Claude Code: how a verdict is handled

Some checks call for judgment rather than a deterministic rule. For these, Claude Code offers hooks with `type: "prompt"`. No shell command runs. Claude Code passes your prompt and the hook's input data to a Claude model, whose sole task is to return a decision as JSON. When more capability is needed, the `model` field selects a different model.

A reply of `"ok": true` means that Claude Code treats the action as it would if the hook were absent. Permission prompts therefore still apply.

A reply of `"ok": false` comes with a `reason`, and its effect varies by event:

| Event | Result of `"ok": false` | Exception |
| :- | :- | :- |
| `Stop`, `SubagentStop` | The `reason` goes back to Claude, which keeps working | With `"impossible": true` in the response, the stop is allowed and the turn ends |
| `PreToolUse` | The tool call is denied, the turn ends, and the `reason` shows in chat as a warning line | With `continueOnBlock: true` on the hook, Claude gets the `reason` as the tool error and can adjust and continue |
| `PostToolUse` | The turn ends and the `reason` shows in chat as a warning line | With `continueOnBlock: true` on the hook, the `reason` is fed to Claude and the turn continues |
| `PostToolBatch`, `UserPromptSubmit`, `UserPromptExpansion` | The turn ends and the `reason` shows in chat as a warning line | |

The two exceptions are set in different places. The `impossible` flag is part of the model's response and marks a condition that can never be satisfied, whereas `continueOnBlock` is part of the hook's configuration.